**Passing refusal fallback state through request options in Ruby, Java, and PHP**

Request options carry the state for the Claude SDKs' beta refusal fallback middleware in these three languages. A Ruby call takes `request_options: {fallback_state: state}`, where the state comes from `Anthropic::BetaFallbackState.new`. Java code sets it with `RequestOptions.builder().fallbackState(state)` after creating it through `BetaFallbackState.create()`. PHP gives two routes for an object made with `new BetaFallbackState()`: the `fallbackState` request option or the constructor's `state`. In each of these SDKs the class to create is `BetaFallbackState`.